Plasma assays, electronic monitoring devices and daily diaries are ways to verify, where applicable, that participants are adhering to a trial protocol, whether in taking the study intervention or using a device. A protocol should say how adherence is assessed, which forms must be completed (a participant drug log is one example), and from which source documents or records compliance is calculated. In the NIH-FDA Phase 2 and 3 protocol template in Anthropic's anthropics/healthcare repository, this content belongs in Section 6.4, Study Intervention Compliance.